The address api.pagespool.com is what the component called Pagespool for Stockfish connects to. That component is one of two bundled in a Claude marketplace plugin for reviewing finished chess games with the Stockfish engine, and its companion is named chess-analysis. The plugin that includes both Pagespool for Stockfish and chess-analysis is Chess Analysis.